**Q: Python SDK: is there a special keyword argument for changing effort on later turns only?**

No dedicated argument is involved. With per-message effort (beta), the change is an ordinary entry in `messages`. Call `client.beta.messages.create`, opt in through `betas`, and leave the top-level `output_config` as it was on earlier requests:

```python
client = anthropic.Anthropic()

response = client.beta.messages.create(
    model="claude-opus-5-6",
    max_tokens=4096,
    output_config={"effort": "high"},
    messages=[
        {"role": "user", "content": "Outline a backup strategy for a small web app."},
        {"role": "assistant", "content": "Back up nightly, copy offsite, test restores monthly."},
        {"role": "system", "content": [], "output_config": {"effort": "low"}},
        {"role": "user", "content": "Give that strategy a short title."},
    ],
    betas=["mid-conversation-output-config-2026-07-01"],
)
```

Here the top level remains `high`, while the system message moves Claude Opus 5.6 to `low` starting with the request for a title. Because nothing before that system message changed, the cached prefix still matches.